**Q: A client of mine has never heard of Jetpost. I assume she'd have to sign up before she could read a summary I send her from Claude?**

She wouldn't need to. The Jetpost plugin for Claude can share any note by email, and its marketplace listing says that you can email anyone, "even people who aren't on Jetpost yet." The listing names clients, partners and new hires as people who can read a note this way without an account. Its sample prompt for the feature is "Email this summary to sarah@company.com." For your client, you would ask Claude the same thing with her address.